**`CLAUDE_CODE_DROP_UNAVAILABLE_DEFERRED_TOOL`**

This Claude Code environment variable, set to `1`, drops a deferred tool call whose tool is unavailable. A deferred call is one that a `PreToolUse` hook paused by returning `"defer"`. Resume the session with a prompt and the variable set:

```text
CLAUDE_CODE_DROP_UNAVAILABLE_DEFERRED_TOOL=1
```

Claude receives an error as the call's result and answers your prompt, and no call is pending when you resume later. If you want the call to execute instead, make the tool available and resume again.